**A notification popped up mid-session in Claude Code about my advisor not activating, and it mentioned tokens. What is it telling me?**

You're seeing the interactive-session notice for an advisor model that ranks below your main model. Its full text is:

```text
Advisor will not activate on the main model (advisor is less capable). Subagents may still use it and may use more tokens · /advisor
```

There are two points in it. First, Claude Code isn't attaching the advisor to requests from the session's main model, although the selection remains in place. Second, the advisor isn't dormant everywhere: subagents whose model it can advise may still use it, and that may consume more tokens. The notice ends by pointing you to the `/advisor` command.